**Turning human review off without Anthropic's approval**

An organization needs Anthropic's approval before it can turn human review off through the Claude API's beta Organization API, and Anthropic support is the channel for requesting it. When the approval is missing, the request fails with HTTP status 400. The caller can see which request field required approval by reading the `field` string in the details object, whose type is `BetaApprovalRequiredErrorDetails`. The error code for this case is `approval_required`.